**Q: Code for Sonnet doing the clicking with Opus advising?**

Anthropic's May 13, 2026 computer and browser use article shows this with the advisor tool (beta). The request's `model` is the executor that runs the loop, here `claude-sonnet-4-6`, and the advisor it can consult, `claude-opus-4-7`, is declared in the tools array. Two beta flags are passed, and the computer tool's display is set to 1280 by 720:

```python
response = client.beta.messages.create(
    model="claude-sonnet-4-6",
    max_tokens=16000,
    betas=["advisor-tool-2026-03-01", "computer-use-2025-11-24"],
    tools=[
        {
            "type": "advisor_20260301",
            "name": "advisor",
            "model": "claude-opus-4-7",
        },
        {
            "type": "computer_20251124",
            "name": "computer",
            "display_width_px": 1280,
            "display_height_px": 720,
        },
    ],
    messages=[...],
)
```

Anthropic presented this pairing as an experimental setting.